Priya maintains a community recipe app on GitHub and set up Claude to review incoming changes. Her teammates' pull requests get feedback, but one from a stranger, submitted from that person's own copy of the repository, got none. She suspects a broken workflow.

The behavior is documented. Claude Code Action is a Claude Code action for GitHub pull requests and issues, and its automatic PR code review solution is meant to review every pull request opened or updated in a repository. The solutions guide, `docs/solutions.md` in anthropics/claude-code-action, attaches one condition: the action skips pull requests from forks unless `allow_fork_prs` is `true`. The stranger's copy is a fork, so the action passed over it. Reviews of such pull requests require `allow_fork_prs` set to `true`, and the guide directs readers to its Security documentation before they allow them.